**Let members add their own connectors**

**Let members add their own connectors** is a Claude for Government setting that was added in release 2026.09.22.1. It is found under Config > Integrations and is available at three levels: tenant, organization, and group. The setting is off by default. Once it is turned on, members can add connectors of their own in Claude Desktop.